Once his invoice-review agent reached its cost target on the Claude API, Tomás started cleaning the repository. He is about to delete the test cases and the code that totals spending for each finished invoice, reasoning that the monthly bill tells him enough.

He should keep both. The Claude Cookbook guide "Cost Optimization on the Claude API" advises keeping the eval and the dollars-per-task logging in your loop, and rerunning the sweep when something moves. The eval is the scored set of test cases. Dollars per task is usage rolled up per completed task, which matters because a cheaper model that takes more turns or retries can cost more end to end. The sweep runs each candidate configuration against the eval.

The triggers for a rerun are a change in workload, a newly shipped model, or a larger eval set. Tomás should run each configuration more than once.